**Testing status: how a limited organization tries out Linked billing**

**Testing** status on an OAuth app gives an organization *limited to billing customers* (one that must bill every model request to a linked user profile) a way to try Linked billing, the Claude Platform OAuth beta. While the app has that status, it can bill a profile linked to the organization that owns the app. The allowance doesn't exist under any other status. For questions about the limit, contact Anthropic support, or your Anthropic account team if you have one.